Nowhere in the astronomy app Skyward does the word "Claude" appear. Stargazers type questions to "Ask the Observatory," and the founder assumes this rebranding puts their questions at some distance from the company's account.

The branding has no effect on attribution. On the Claude API, Anthropic ties each request to the organization that makes the call. Stargazers are end customers, since they use Claude through the product, and their requests arrive under Skyward's organization whether or not they ever see the name. Without user profiles, one stargazer's usage can lead to a restriction or ban on the whole organization.

User profiles are what separate the traffic. Skyward creates one for each end customer and sends its ID with every request made for that person. A restriction or ban can then apply to that one profile instead.